Traffic can leave a Windows machine without passing the domain allowlist if a sandboxed command reaches a local proxy or forwarder that carries data off the machine. That becomes possible once loopback is open, because services listening on `127.0.0.0/8` or `::1`, on TCP or UDP ports, are then reachable from inside the sandbox, regardless of who launched them or at what time. In Anthropic Sandbox Runtime (srt), whose Windows support is in alpha, this is the effect of opening loopback with `network.allowLocalBinding`.